An agent that has run dozens of web searches still has its original search calls in view after a default round of tool result clearing, even though the older search results are gone. The Claude API behaves this way under context editing (beta header `context-management-2025-06-27`) because the `clear_tool_uses_20250919` strategy targets results unless configured otherwise. Whether the call parameters, such as what was searched for, are cleared together with those results depends on a single setting that starts at `false`: `clear_tool_inputs`.